**DNS is clean, yet the application never hears from Claude**

Omar, an operations engineer at a ticketing company, has confirmed that the MCP server's hostname resolves to a public address. Still, connecting it in Claude fails with "Couldn't reach the MCP server," and the application logs show no incoming request.

Something in front of the server may be turning Claude away. A CDN, a web application firewall (WAF), a bot-management rule, or a rate limiter can block a Claude connector request even when DNS is correct, and the connection then fails before the application sees anything.

The evidence sits one layer out. Omar should open the edge or CDN logs and search for `403` or `429` responses that his application did not generate, paying special attention to the time of a Connect attempt. Clicking Connect in Claude while watching those logs makes a matching entry easier to spot.